**Q: How much visual freedom does an individual Claude for Manufacturing skill have? Own colors, a banner image, a tagline?**

None of those three. The "what not to do" list in the Claude for Manufacturing artifact style, `shared/artifact-style.md`, tells the plugin's skills not to invent a new palette per skill and not to add a hero (a banner at the top of the page), an illustration or marketing copy. The plugin shares one visual system so that every page a skill produces reads as the same product. The guide treats these pages as operating tools for a plant and sums up the intended look as "A shop drawing, not a landing page."